Keycloak has to meet two conditions before it is configured for workload authorization grants from a self-hosted Claude Managed Agents deployment. It must be reachable at an `https` URL that involves no redirect, and its clock must differ from the clocks on the deployment's servers by less than 30 seconds. The administrator also needs four inputs on hand: the deployment's issuer URL, the deployment's key set file, the exact URL of the MCP server, and that server's scope names.